A copywriter at an accounting software company keeps receiving requests to "write something for small businesses" with no sense of who the reader is or what to say. Two sections of the brief from the campaign-plan skill in Anthropic's Marketing plugin give him that grounding.

Target Audience describes a primary segment and, if applicable, a secondary one. It covers their pain points and motivations, where they spend time (channels, communities, publications), and their buying stage: awareness, consideration, or decision.

Key Messages then supplies the wording to work from. It states a core campaign message in one sentence and adds 3-4 supporting messages tailored to the audience's pain points. If different channels need different tones, it includes message variations by channel. Each message comes with proof points or evidence. If his team runs `/campaign-plan`, he can write from these two sections.